Nearly three months ago, a regional theater's volunteer developer hand-signed a 90-day certificate so Claude could check seat maps. Expiry is close, and nothing in the cluster is scheduled to replace it.

A Claude Platform MCP tunnel (research preview) installed with the Anthropic Helm chart without programmatic access gets no cert-renew CronJob, so renewal is manual. Work in the `mcp-tunnel/` directory kept from the install and sign a new server certificate with the existing certificate authority (CA). Do not regenerate the CA.

```bash
export TUNNEL_DOMAIN=YOUR_TUNNEL_DOMAIN_HERE
openssl req -new -key data/tls.key -out /tmp/server.csr \
  -subj "/CN=${TUNNEL_DOMAIN}"
openssl x509 -req -in /tmp/server.csr \
  -CA data/ca.crt -CAkey data/ca.key -CAcreateserial \
  -out data/tls.crt -days 90 -extfile data/tls.ext

kubectl -n mcp-tunnel create secret generic mcp-tunnel-cert \
  --from-file=tls.crt=data/tls.crt --from-file=tls.key=data/tls.key \
  --dry-run=client -o yaml | kubectl apply -f -
```

The last command updates the `mcp-tunnel-cert` Secret, and the proxy hot-reloads the certificate from its mount. Tracking the next expiry date stays with the developer.